**Q: After upgrading Claude Code, our gateway refuses to start with a config that used to boot. We have a blank group entry and an `email_domain` written with an @ sign. Related?**

Yes, either one is enough to stop it. Claude Code 2.1.232 (August 13, 2026) made the gateway fail at boot on:

- empty entries in `managed.policies[].match.groups`
- empty entries in `admin.admin_groups`
- malformed `email_domain` values: empty, or containing `@`, whitespace or commas

Earlier versions let such values through, and they could silently match no one or grant admin access. Fill in or remove the blank group entry, and rewrite `email_domain` as a non-empty value with no `@`, whitespace or commas.